A coding school is building a flashcard app that drills students on Claude Platform. One developer is writing the card about changing Claude's operator instructions partway through a conversation, and the card template has two blank fields: "HIPAA status" and "endpoint".

The card describes mid-conversation system messages, which are messages with `role` `"system"` appended to `messages` at the point where an instruction starts to apply. The first blank is "Eligible". The second is `/v1/messages` with `role: "system"` messages, which is the Messages API endpoint that the status applies to.

If the template also has a zero data retention field, the developer should not copy the HIPAA entry word for word. That status is eligible as well, with the added note that restrictions apply to Covered Models. The feature itself is available on select models only, including Claude Opus 5.5 and Claude Haiku 5.5.